**Result content for the `screenshot` member**

The `screenshot` member of the computer use toolset (`computer_toolset_20260801`) on Claude Platform asks your application for a capture of the display. Its `tool_result` carries an image, not text, so `content` is a list holding an image block. A Python handler can build that list like this, where `png_base64` is the base64-encoded PNG that your code captured:

```python
def screenshot_content(png_base64):
    return [
        {
            "type": "image",
            "source": {
                "type": "base64",
                "media_type": "image/png",
                "data": png_base64,
            },
        }
    ]
```

The image must already fit the model's image size limits, because the API rejects an oversized `tool_result` image with a validation error.